# Decision Guide: Which AI Governance Tool Fits the Task?

This guide covers the AI Governance plugin (`ai-governance-legal`) in Anthropic's claude-for-legal repository. The right command depends on what has landed on counsel's desk.

**Is it a vendor's AI agreement?** Run the vendor review command, followed by the vendor or the file:

```
/ai-governance-legal:vendor-ai-review openai-terms.pdf
```

Expect three things back: a term-by-term comparison with the team's positions, proposed redlines, and gaps to escalate.

**Is it a new regulation or guidance document?** Use `/ai-governance-legal:reg-gap-analysis`, also called the gap check, which handles incoming regulations by comparing them with current policy and practice. The analysis is manual, so the user must name the regulation or document to examine.

**Is the need for ongoing, automated monitoring of regulation?** The gap check does not provide that alone. The plugin's README says to pair it with the `regulatory-legal` plugin, if that plugin is installed.

**Is the change coming from inside the organization?** When practice may have moved away from written policy, the tool is `/ai-governance-legal:policy-monitor`. It covers internal practice drift, while the gap check covers external rules, so the two address change from different directions.

**Does the question belong to another practice area?** AI governance is the third leg of a "plugin triangle" with the product counsel and privacy plugins, and the three are built to work together. Handoffs among them are explicit: a plugin flags that another is needed and states the question to be answered there.

Whichever route applies, the output is a draft for attorney review and not a legal conclusion.